Someone has to track which calls are still running, hold a `wait` call until a result is ready, and send `status: "running"` for slow work. For async tools on the Claude Messages API, that job falls to a loop that the developer writes, calling the API directly. The ready-made alternative in the Anthropic SDK can't take it on: a tool function has no means of returning a running result, and a wait call gets an unknown-tool reply such as `Error: Tool 'wait' not found`. That alternative is the SDK's tool runner.